**Weak and strong versions of three proposals**

In eval hill-climbing, an analyzer subagent studies train-split transcripts of a Claude-powered app and proposes a change that is then tested on the full eval, including held-out test cases. The pairs below concern a recipe assistant.

**Pair 1: adding a rule**

- Weak: "If the user mentions tahini, miso or almond flour, check for substitutions."
- Strong: "When a user says an ingredient is unavailable, offer a substitute before giving the method."

The weak line copies nouns out of the failing train cases. It overfits: train improves and held-out cases gain nothing. The strong line names the failure behavior, which is what "generalize, don't memorize" asks for.

**Pair 2: removing a block**

- Weak: "Delete the serving-size paragraph; five cases recover."
- Strong: "Delete the serving-size paragraph; five cases should recover, and the three scaling cases will probably regress."

A transcript reveals what a prompt block causes the model to do. It does not reveal what the block prevents, or what it enables without any visible action. A deletion therefore needs predicted losers as well as predicted winners.

**Pair 3: the shape of the reply**

- Weak: a list of four ideas in prose.
- Strong: one unified diff against the system prompt that edits the intro, the format rules and an example, all to fix missed substitutions.

The analyzer owes exactly one concrete change, aimed at the behavior that most often costs the target metric. Multiple hunks are allowed as long as each one serves that behavior.